Front-desk staff at a chain of veterinary clinics want to ask Claude which appointment slots are open. The scheduling data sits behind a new internal MCP (Model Context Protocol) server, and the company already reaches one other internal server from claude.ai through an MCP tunnel in Claude Enterprise.

The existing tunnel can serve the scheduling server too, and the work has two parts. On the infrastructure side, the developer adds a route to the tunnel stack, the tunnel software running on the company's cluster or host. A route maps a name to the server's internal URL. On the claude.ai side, someone with the Owner or Primary Owner role adds a custom connector for that server.

If a colleague already created the scheduling route earlier and only the connector is missing, the developer skips the route work and asks the Owner to add the connector.